Out of the box, your service's OpenTelemetry trace and the Claude API's spans for the same request are two unrelated traces. Joining them means handing the API your trace context, so that its spans become children of the span in your code that made the call. The Claude API looks for that context in one place on each request: the W3C `traceparent` header. You can have the Anthropic SDK write the header by setting up SDK tracing, or copy the current span's context into the headers yourself when using another client.